An aquarium supply shop's developer has three candidate labels for his bundle of water-chemistry instructions for Claude: `Reef Dosing`, `reef_dosing` and `<reef>dosing</reef>`. He can't decide which looks best.

None of them is valid. The bundle is an Agent Skill, and the label is the required `name` field in the YAML frontmatter of its `SKILL.md` file. That field accepts only lowercase letters, numbers and hyphens, has a maximum of 64 characters, and may contain neither XML tags nor reserved words. `Reef Dosing` fails on its capitals and its space, `reef_dosing` fails on the underscore, and the third fails on its tags. A hyphenated lowercase version satisfies the character and length rules:

```markdown
---
name: reef-dosing
description: Calculates reef tank supplement doses from water test results. Use when a customer shares calcium or alkalinity readings.
---
```